A voice-driven kitchen assistant runs its requests in fast mode for quick replies. Its developer is happy to pay for speed on the first try, but when a refused request passes to a backup model, he would accept a slower answer at ordinary prices.

The app uses server-side fallback, the beta Claude API feature (header `server-side-fallback-2026-07-01`) that retries a refused request on another model. An attempt that runs in fast mode follows Fast mode pricing, and that includes a fallback attempt.

Speed can be set per entry in the request's `fallbacks` list. Setting `speed` to `null` on an entry runs that attempt at standard speed and standard prices. He adds this field to the entry for his backup model:

```json
"speed": null
```

If that model takes over, its attempt is billed at the model's standard prices.